**Why would a company that already ships Claude in its product also hand it to its own staff? What was GitLab's reasoning?**

Taylor McCaslin, product lead for AI and ML tech at GitLab, gave the reason in Anthropic's GitLab case study: "By using the same Claude models internally that we offer externally, we're better able to build AI solutions that we trust and use ourselves." McCaslin's focus was getting Claude's capabilities into the hands of GitLab team members in many departments, ranging from engineering to marketing. GitLab offered Claude in its products through the Anthropic API and gave staff access through Claude for Work.